# Worked example: a configuration change reaches a running Claude Desktop

An administrator of a third-party Claude Desktop deployment wants managed-configuration changes noticed quickly and applied within a working day. The chosen key and value pairs are:

```
configRecheckIntervalMinutes = 5
relaunchEnforcementHours = 8
```

**Detection.** `configRecheckIntervalMinutes` is the gap between the running app's checks for a changed managed configuration. It accepts 2 to 30, falls back to 10 when blank, and needs version 1.46388.1 or later. Here the app checks every 5 minutes.

**Countdown.** The administrator publishes a change that needs a restart, and that starts the `relaunchEnforcementHours` countdown. This key, the "Configuration relaunch window", dates from version 1.40609.0 and accepts 0 to 336. Users here can carry on for 8 hours. Leaving it unset would have given them 24 hours, and `0` would have demanded the restart at once.

**Deadline.** After 8 hours, a restart dialog blocks the app. Claude Desktop then restarts on its own once 2 minutes pass with no activity and no running task.

**An exception on first rollout.** Users do not always see a countdown. The first time an MDM (device management) profile that sets more than app-behavior keys arrives at an app that is already running, the restart dialog can appear without one.

**Where the values belong.** Suppose this organization's MDM profile consists only of app-behavior keys. Claude Desktop then ignores user or server values that could undo `relaunchEnforcementHours`, `configRecheckIntervalMinutes` or `releaseChannel`, so the administrator sets any of those values in MDM.